Anthropic's guide to deploying Claude Cowork, announced in April 2026, describes how the company's own finance, legal, sales and product teams use Cowork in production. It also includes customer stories from Thomson Reuters, Zapier and Jamf. Anthropic acknowledges that many of the examples come from its own teams and customers, and says the patterns and lessons learned are "broadly applicable across industries and companies."